A new naming convention at an architecture firm means every cloud resource gets a replacement, including the Google Cloud Storage bucket that receives Claude's safety data for a drawing-annotation assistant. The developer has a ticket to create the new bucket and switch over this sprint.

The ticket needs an earlier step. The bucket is customer-owned storage for Enterprise Frontier Safeguards (EFS), a beta feature of Claude Platform in which a workspace sends Sealed Safety Data to a bucket that the organization owns. Anthropic limits the number of buckets, so a team on Google Cloud Storage talks to its Anthropic account team before moving to a new one.

The same conversation is needed for the same reason when a team on Amazon S3 wants to move to a Google Cloud Storage bucket.